A household budgeting app asks Claude Opus 4.7 to compare loan payoff strategies across several balances and interest rates. The answers skim the problem, and the developer has spent a week piling instructions into the prompt to force deeper analysis.

The recommended fix for shallow reasoning on complex problems with Claude Opus 4.7 is to raise effort instead of prompting around it. Effort, set through `output_config.effort`, controls how many tokens the model spends. With the Python SDK:

```python
client = anthropic.Anthropic()

response = client.messages.create(
    model="claude-opus-4-7",
    max_tokens=4096,
    messages=[
        {"role": "user", "content": "Compare payoff strategies for my three loans."}
    ],
    output_config={"effort": "high"},
)
```

There is a fallback when effort must stay low for latency. In that case, add targeted guidance to the prompt, such as "This task involves multistep reasoning. Think carefully before responding."